The conference is over, and Samuel, who organized it, wants its workspace out of his crowded list in Claude Cowork. He hesitates because the speaker slides and budget spreadsheets sit in a folder on his computer that he still needs for next year.

Archiving the project is the right move. When a classic project is archived in Claude Cowork, its metadata is removed from the UI, so it stops cluttering the interface, but that metadata is not removed locally. Any related files or folders stored on the computer are not affected.

Samuel can archive the conference project and find his slides and spreadsheets where he left them. Because archiving leaves the local metadata and files in place, it tidies his view in Cowork and doesn't clear anything from his disk.